An operations director at a hotel group had two projects going: one team wanted deep written research on guest travel patterns, and another wanted to build its own automated helper. He wondered which parts of Microsoft's AI assistant would let each team pick a different underlying model.

When Claude came to Microsoft 365 Copilot, announced on September 24, 2025, it started in two places: Microsoft's Researcher agent, which handles multistep research, and Copilot Studio, where agents are created and customized. Enterprise customers could choose Claude Sonnet 4 and Claude Opus 4.1 alongside the existing model options, so the earlier choices remained. Anthropic said this gave organizations greater flexibility to select the right AI for their specific business needs. The director's first team would look to Researcher, which offered Claude Opus 4.1, and the second to Copilot Studio, which offered both models.